Human agents will be able to concentrate on complex issues requiring expertise, with gains in customer satisfaction and employee development, as businesses apply generative AI to ambiguous and highly fluid self-service use cases. This is a forecast, and it names Q among the generative AI tools businesses will use. It comes from Jack Hutton of Amazon Q in Connect, Amazon Connect's Claude-powered assistant, quoted in Anthropic's case study.